`ANTHROPIC_WEBHOOK_SIGNING_KEY` is the environment variable that holds the secret for verifying Claude Managed Agents webhooks. An Anthropic Java SDK client built with `AnthropicOkHttpClient.fromEnv()` reads the secret from it. The beta method `client.beta().webhooks().unwrap(...)`, which checks a webhook's signature and timestamp and parses the event, then uses that secret.

```java
import com.anthropic.client.okhttp.AnthropicOkHttpClient;

var client = AnthropicOkHttpClient.fromEnv(); // reads ANTHROPIC_WEBHOOK_SIGNING_KEY
```